**A claude.ai connector that still needed authentication after being authorized**

On older Claude Code versions, a user could complete a claude.ai connector's authorization flow and find the problem unresolved. This happened when the token claude.ai had rejected was the one from the Claude Code login, so the connector's own authorization was never the cause. Versions earlier than v2.1.222 displayed that failure as a connector needing authentication, which sent people to the wrong fix. The state is now named `session token rejected` in `/mcp`, and the remedy is `/login` followed by a reconnect.